The tool names `send_event` and `search_content` appear together on a Claude marketplace page in the "Emotional health & sleep" category. They are the only two tools that page lists. The page belongs to Insight Timer, a service whose listing says Claude can surface tracks, teachers, or talks from its library on request.